Beekeepers use an advice app to work through hive problems over many messages. Its developer hands the opening analysis to one Claude model, then passes later follow-ups to a different one to save time, assuming that everything from earlier in the chat carries across.

That assumption is unsafe on the Claude API. For many pairs of Claude models, switching partway through a conversation drops the thinking that the earlier model produced, the reasoning it did apart from its visible reply. The second model then continues without that work. The same switch also starts the prompt cache over.

The fix is to choose the model per conversation: assign one when the beekeeper opens the chat and keep it to the end. If some follow-ups need less or more work than others, the developer varies effort within the conversation and leaves the model alone.